**Q: I don't really use the command line, I just have the Claude desktop app. Can I still get the Champion Kit plugin, and where do I click?**

Yes, the `champion-kit` plugin for Claude Code can be installed from the desktop app in four steps:

1. Open the **Code** tab and start a local session.
2. Click **+** next to the prompt box and select **Add plugins**. If the menu shows **Plugins**, select that and then **Browse plugins**.
3. Find `champion-kit`, select it, and choose a scope. Your user account is the usual choice.
4. Type `/champion-kit:` in the prompt box, and the plugin's commands appear.